**`session.thread_status_terminated`**

`session.thread_status_terminated` fires on the session stream of a Claude Managed Agents (beta) multiagent session when a thread, one agent's isolated event stream, ends. Example causes include archiving the thread and an unrecoverable error. It also fires for an advisor consultation thread once the consultation is over; an advisor is a model that the primary thread can consult mid-turn for strategic guidance. The payload names the thread with `session_thread_id` and the agent with `agent_name`.